The morning after an HR onboarding-email generator was published, the staff demo account started failing with `linked_billing_required`. During the trial phase, the team had connected their own company organization as if it were a customer, and it worked fine.

This happens with Linked billing on Claude Platform (beta) when Anthropic has limited your organization to billing customers. Under that limit, a link to the organization that owns the app works only while the app has the **Testing** status. Once you publish the app, requests billed through that self-link get `linked_billing_required`. The condition matters: the restriction applies to organizations that Anthropic has limited in this way. A team in that position should treat the link to its own organization as a testing-only arrangement and stop routing demo traffic through it before publishing.